Above the first user turn of a transcript, the claude-api skill's full eval viewer (`build-report.mjs`) can display the document or image that a case gave to the Claude app. The lite report shows nothing there, as it renders no artifacts. To get an input artifact into that position, the eval runner records it on the case's row in `results.jsonl`, with a path relative to the flow root, under the `attachments` key:

```json
"attachments": [{"kind":"pdf","ref":"baseline/inputs/case_3.pdf","alt":"source doc"}]
```